`slack.post_message` and `email.create_draft` / `email.send` are template schemas for mocked connectors in Anthropic's launch-your-agent Claude Code skill. The Slack schema requires `channel` and `text`, and `thread_ts` is optional:

```jsonc
// slack.post_message
{"type":"object","required":["channel","text"],"properties":{
  "channel":{"type":"string","description":"Channel name or ID"},
  "text":{"type":"string","description":"Message body (markdown)"},
  "thread_ts":{"type":"string","description":"Optional thread to reply in"}}}
```

The email schema requires `to`, `subject` and `body_markdown`. Its optional fields are `cc` and `attachments`, the latter given as paths under `/mnt/session/outputs/`.